**Before and after: Elation Health's Clinical Insights**

Clinical Insights is a chart search and summary feature inside Elation Health's electronic health record (EHR) for primary care. It launched in September 2025 on another provider's model and later moved to Claude. Claude Haiku 4.5 is now the only model behind it. This comparison uses the results reported in Anthropic's customer story.

| Area | With the earlier provider | After the migration to Claude |
|---|---|---|
| Speed | Median time to first results was 26 seconds, too slow for tightly scheduled primary care visits | Median time to first insight dropped by 61% |
| Trust | Clinicians needed clear citations to chart data so they could verify every statement at a glance | Summaries are cited and clinician-controlled, and appear directly in the EHR |
| Prompts | The team had added workarounds for other model providers | Prompt engineering was simplified by removing workarounds |
| Usage | The feature already helped clinicians search and summarize charts | Usage doubled |

A further requirement stood beside speed and trust: fit for regulated healthcare workflows, in which models must operate within HIPAA-compliant environments and strict governance frameworks.

The speed gain works together with streaming, meaning that the UI displays a response as it is generated. Clinicians can start reading before the answer is finished, which connects the workflow more naturally to a live visit.

On quality, the claim comes from Kyna Fong, Elation's CEO and Co-Founder: "Claude delivers higher accuracy on chart-based evaluation tasks while operating at a fraction of the latency." She added that Claude's performance on long context and on following instructions was strong enough that Elation did not need to re-engineer its pipeline or rewrite its prompts extensively.